**Running a deployment and then looking up the run**

Starting a run of a Claude Managed Agents (beta) deployment and inspecting runs afterward involve two different SDK resources. The action belongs to `client.beta.deployments`, where `run` sits beside `create`, `update`, `pause`, `unpause` and `archive` in Python and TypeScript. Lookups belong to a second resource that offers `list` and `retrieve`. Its name depends on the language: `client.beta.deployment_runs` in Python and `client.beta.deploymentRuns` in TypeScript.